**Generating MCP Registry DNS keys on a Mac**

A Mac user creating a key for DNS authentication with the official MCP (Model Context Protocol) Registry, which is in preview, has two options. ECDSA P-384 keys can be made with the LibreSSL `openssl` that ships with macOS. Ed25519 keys cannot, so every `openssl` call has to be swapped for a full path: `/opt/homebrew/opt/openssl@3/bin/openssl` on Apple Silicon or `/usr/local/opt/openssl@3/bin/openssl` on Intel. Those binaries come from installing OpenSSL 3 with `brew install openssl@3`.